**`openssl@3` on macOS for MCP Registry DNS authentication**

`brew install openssl@3` installs the OpenSSL 3 that macOS users need for Ed25519 keys in DNS authentication to the official Model Context Protocol (MCP) Registry, currently in preview. After installing, invoke that binary explicitly in place of `openssl`:

```bash
brew install openssl@3
# Apple Silicon
/opt/homebrew/opt/openssl@3/bin/openssl genpkey -algorithm Ed25519 -out key.pem
# Intel
/usr/local/opt/openssl@3/bin/openssl genpkey -algorithm Ed25519 -out key.pem
```

The ECDSA P-384 codepath works on the default LibreSSL.